**Did the team turn this on, and when did it change?**

After a linting plugin begins behaving differently, a QA analyst wants to know when it was last updated, which project it belongs to, and whether the repository's shared configuration enables it. He has been digging through chat history for clues.

Claude Code's `claude plugin list --json` reports all of this. `installedAt` and `lastUpdated` are ISO timestamps for the install and the latest update, and they exist for marketplace installs only. `projectPath` names the project an install belongs to and appears only at `project` and `local` scope. `projectEnabled` is a boolean telling whether the project's shared `.claude/settings.json` turns the plugin on; it covers marketplace installs only and requires Claude Code v2.1.285 or later.

He compares `projectEnabled` with `enabled`, which reflects his merged settings instead of the shared file alone.